A legal operations manager keeps the company's acquisition work and its financing work as separate projects. She has just had a special committee meeting written up and wants to find the draft and know which background it drew on.

Her setup has matter workspaces enabled in Anthropic's corporate-legal plugin, meaning that the setting under `## Matter workspaces` in the practice-level CLAUDE.md is switched on. In that case the board-minutes skill tells Claude to load the active matter's `matter.md` for matter-specific context and overrides. Outputs are written to the matter folder:

```
~/.claude/plugins/config/claude-for-legal/corporate-legal/matters/<matter-slug>/
```

The skill also sets a boundary: Claude is never to read another matter's files unless `Cross-matter context` is `on`. Without that setting on, the instruction keeps the financing matter's files out of a draft for the acquisition matter.